**What raises spend on Claude's pull request reviews**

Two choices push up what an organization spends on Claude's GitHub pull request reviews: making each review more thorough and running reviews more frequently. Thoroughness comes from the review level, which has a default for the whole Claude organization. Frequency comes from the choice of when reviews run, made per repository or across a GitHub organization. Once setup is done, an Owner or Claude Ship admin controls both in Organization settings > Claude Ship, the claude.ai page that configures Claude Code's Code Review.